**Q: I'm switching our self-hosted Claude Managed Agents server to the `bedrock-mantle` endpoint. Is the existing `bedrock:InvokeModel` permission on our role enough?**

No, that endpoint needs a different permission. The `bedrock` provider has a setting, `inference.api` (`CMA_INFERENCE__API`), that selects which Amazon Bedrock API carries the calls. The default is `invoke_model`, and `messages` selects the Claude in Amazon Bedrock (`bedrock-mantle`) endpoint:

```yaml
inference:
  provider: bedrock
  api: messages
```

With `messages`, the server's AWS role needs `bedrock-mantle:CreateInference` in place of `bedrock:InvokeModel` and `bedrock:InvokeModelWithResponseStream`. Grant it before you restart the servers on the new setting. No provider other than `bedrock` uses `inference.api`.